A restaurant group's operations director is hiring a general manager. She has lost track of which applicants have been phoned and which have met the owners, and her interviewers all ask different questions. Two skills in Anthropic's HR Plugin address these problems. A skill is domain knowledge that Claude uses automatically when relevant, in Cowork or in Claude Code, so she doesn't need a slash command.

The `recruiting-pipeline` skill tracks and manages the recruiting pipeline through its stages: source, screen, interview and offer. That gives her a way to organize where each applicant stands.

The `interview-prep` skill creates structured interview plans made of competency-based questions, scorecards and debrief templates. Her interviewers get a shared set of questions, a scorecard to fill in and a template for the discussion afterward. Both skills work without any integrations.